The scope is the outermost of three nested levels in Claude Tag, and it is where identity and access are set. A scope holds Slack channels, each of which keeps its own memory, supplemented by workspace notes shared from public channels. Each channel in turn holds threads, and work in progress lives in the thread. One-to-one DMs with Claude fall outside every scope and run on your own account. An Owner can turn off DMs for the whole organization.